**Writing the 5xx branch of my Compliance API client. Which statuses are transient, and which aren't?**

Treat 502, 503, 504, 529, and any 500 without the `x-should-retry: false` header as transient. Retry them with exponential backoff, starting at 1 second and doubling up to 60 seconds.

Four kinds of 503 fall outside that rule:

- A small set of local session 503s (sessions run on users' machines) that depend on an organization's settings or encryption key rather than on load.
- A 503 with `error.details.error_code` of `deletion_not_run` that carries `x-should-retry: false`.
- A 503 whose code is `organization_data_location_unknown`.
- A Security posture 503, which can keep recurring for one organization.

A 500 with `x-should-retry: false` is deterministic, so don't retry it.